"Why won't it let me pick the reporting permission?" asks the owner of a Claude Enterprise organization at a bicycle-share company. She is creating a key for a developer whose tool will graph costs and invite new mechanics' supervisors.

The limit comes from her role. On an Enterprise Admin API key, a scope names what the key is allowed to do, and an organization owner can select Compliance API scopes only, on a key for their own organization only. Her developer needs `read:analytics` for the cost reports and `write:members` for the invites, and both lie outside the Compliance API.

The person to ask is the primary owner, who can select any scope. One key can carry scopes from several APIs, so a single request can cover both. The same route applies if she later needs a key for an organization that is not her own.